**Troubleshooting: Claude API calls from C# time out sooner than expected**

*Symptom 1: a call to `client.Messages.Create` gives up well before 10 minutes.*

In the Anthropic C# SDK, 10 minutes is the default timeout for non-streaming requests, but it does not hold for every request. When `MaxTokens` is under 20,000, the default is shorter and can be as low as 30 seconds. A request with `MaxTokens = 1024` falls under the shorter rule.

The fix is an explicit `Timeout`, which takes a `TimeSpan`. Set it on the client to cover its requests:

```csharp
using System;
using Anthropic;

AnthropicClient client = new() { Timeout = TimeSpan.FromSeconds(42) };
```

If only one call needs a different limit, use `WithOptions`. In this snippet `parameters` is the request's `MessageCreateParams`:

```csharp
var message = await client
    .WithOptions(options => options with { Timeout = TimeSpan.FromSeconds(42) })
    .Messages.Create(parameters);
```

*Symptom 2: the call seems to take several times the timeout.*

Timeouts are among the errors that the SDK retries, together with connection errors and the statuses 408, 409, 429 and 5xx. With the default of two retries, one method call can make three attempts.

*Symptom 3: a stream from `client.Messages.CreateStreaming` starts and then fails.*

Streams have their own limit, which measures silence. Once a stream has started, it fails by default after 5 minutes in which no data arrives. The setting is `StreamIdleTimeout`, available on the client and in `WithOptions`. Assign `Timeout.InfiniteTimeSpan` to it to remove the limit entirely.